**I'm tweaking a GIF character for claude-desktop-buddy over and over. I think there's a way to load it by USB and skip Bluetooth. Am I remembering correctly?**

You are. The usual route is to drop a character pack folder on the Hardware Buddy window of the Claude desktop app, which streams it over BLE (Bluetooth Low Energy). When iterating, you can skip that round-trip with a script from the anthropics/claude-desktop-buddy repository:

```bash
tools/flash_character.py characters/bufo
```

Here `characters/bufo` is the repository's example pack. The script stages the pack into `data/` and then runs the PlatformIO command `pio run -t uploadfs` directly over USB.